Two days ago Ingrid, a recruiter, submitted her job-description routine for company-wide use in Claude. She has stopped touching it for fear of disturbing the approval, and she keeps messaging the owner to ask where things stand.

Neither precaution is necessary. Her routine is a skill submitted with "Publish to org," available on Team and Enterprise plans, and her organization requires review before a skill is published to its library. While the review is waiting, Ingrid can keep using and editing her own copy. If she changes her mind, she can withdraw the submission.

The skill displays its status, which is one of three values: pending, changes requested, or published. A status of changes requested comes with the reviewer's note. When the skill is approved, Ingrid gets an email.